**Q:** `claude doctor` says auto-updates are enabled. npm install, Claude for Government laptop, not signed in yet. Harmless, right?

**A:** No, treat it as a failed check. When `claude doctor` runs before sign-in on the standard installer or an npm install, enabled auto-updates likely mean the `env` block of your managed settings did not reach Claude Code. A correctly configured device reports auto-updates as disabled by this entry in that block:

```json
"CLAUDE_CODE_DISABLE_NONESSENTIAL_TRAFFIC": "1"
```

Compare what you deployed with the sample managed settings for Claude for Government, correct any differences, and restart Claude Code. Homebrew, WinGet, and Linux package installs behave differently and report updates as managed by the package manager. Claude Code is in early access in Claude for Government.